**Q: The Agent Skill draft I got from Claude defines "win rate" and puts the whole table schema inline. Leave it as is?**

Both are worth fixing, and the instance that wrote the draft ("Claude A") can make the changes.

First comes a conciseness review, checking for explanations the Skill doesn't need. A request could be: "Remove the explanation about what win rate means - Claude already knows that." Once Claude loads `SKILL.md`, every token in it competes with conversation history and other context.

Second, improve the information architecture, meaning how the content is organized. For the schema, try: "Organize this so the table schema is in a separate reference file. We might add more tables later." Claude reads such additional files only as needed.